**Two calls with a `text` input, two different operations**

Entering the word "install" and pressing Enter both arrive from Claude's browser use tool with an `input` that has a single `text` key: `{ "text": "install" }` and `{ "text": "Enter" }`. The arguments alone don't reveal the operation, because browser member inputs include no `action` field. What separates them sits one level up on the `tool_use` block. The first has `"name": "type"`, the second has `"name": "key"`, and each is tagged `"toolset_name": "browser"`, which applies to every call from `browser_toolset_20260801`.